Priya keeps a dozen freelance projects and years of old downloads in her home folder. While Claude Code ran a build script for one of them, the script listed files from an unrelated folder, even though Bash sandboxing was on. Bash sandboxing is the Claude Code feature in which the operating system limits where Claude's shell commands can write and which hosts they can reach, and by default sandboxed commands can still read files in the home folder.

To narrow that, Priya sets the `permissions.blockReadsOutsideWorkingDirectories` key to `true` in a settings file, which requires Claude Code v2.1.257 or later. The key limits what sandboxed commands can read in her home folder and in common mount points such as `/mnt`. Her working directories stay readable, along with some files that Git and Claude Code need. In some cases the block skips sandboxed commands.